Felix built an internal service that approves or rejects prompts sent to Claude, and he wants a nightly job confirming that the checks are wired up. That arrangement is Inference hooks, and the Claude Compliance API describes it in the response to `GET /v1/compliance/organizations/{organization_id}/settings`.

The job should look for `inference_hooks_configuration`. The entry appears only when two things hold: `inference_hooks_enabled` is true, and an endpoint has been saved. If the entry is missing, no prompt is inspected, which makes absence a good alert condition.

Some checks are out of reach for this job. The response never contains the endpoint address, request headers, signing secret or blocked prompt message, so Felix cannot use it to confirm that the right address is saved. Roles excluded from inspection are not reflected either.